**Q: I'm new to enterprise AI. What problems were Athena Intelligence's customers struggling with in the first place?**

Anthropic's case study on Athena Intelligence describes a set of problems common to Athena's customers in regulated industries. The first is how analysts spend their time: most of it goes to repetitive, low-value tasks instead of strategic analysis. The second is data. Enterprise information is spread over dozens of systems, takes enormous manual effort to synthesize, and is rarely clean, with poorly documented systems, legacy formats and conflicting sources being the norm. The third is the bar these industries set, since they demand accuracy, transparency and auditability at every step. Athena addresses these problems with a workspace and autonomous agent built on Claude.